**Q: Be honest: is getting the Core Maintainers to sponsor my MCP proposal a fast lane compared with going through a Working Group? And as an author, do I get to be there when it's discussed?**

There is no separate lane. SEP-3398, the Model Context Protocol (MCP) release cycle proposal accepted on 2026-10-14, puts SEPs sponsored by a Working Group and SEPs sponsored by the Core Maintainer group in the same queue, on the same review schedule, with the same acceptance requirements.

Authors are invited. Once a SEP is selected for discussion, the release manager invites all of its authors to the Core Maintainer meeting, together with the Working Group lead or the designated Core Maintainer, depending on which group sponsored it.